Nothing is filtered out when a Claude Messages API request names a Model Context Protocol (MCP) server in its toolset and adds no further settings: every tool is enabled with default configuration. A developer who wants less than that can allowlist chosen tools or denylist unwanted ones, and individual tools can be given custom settings. For a server called `example-mcp`, the everything-on case is this minimal `mcp_toolset` entry of the beta MCP connector:

```json
{"type": "mcp_toolset", "mcp_server_name": "example-mcp"}
```